**Predicting what the next call will deduct**

Two questions give the deduction for any request in a tool-calling loop. How many tokens did the model produce as thinking, tool calls or text? How many tokens of the input were new to it? A 2,800-token tool result followed by 4,000 tokens of thinking and a tool call comes to 6,800, regardless of the repeated history sent with it. This is the counting rule for `task_budget`, the Claude API's advisory allowance for an agentic loop, available in beta with the `task-budgets-2026-03-13` header.